**Unions identified by `Name` or `Command` in the C# SDK**

Not every union in the Anthropic C# SDK signals its variant through `Type`. A few use `Name` or `Command`, and in v13 those properties change from `JsonElement` to `ApiEnum<string, T>` just as a union's `Type` does. Variant classes are exempt, so `TextBlock.Type` needs no edit and remains a `JsonElement`. An example of a union property that does need updating during the upgrade is `BetaMemoryTool20250818Command.Command`.